**Q: A teammate says Claude Sonnet 4.5 is retired, yet we access Claude through a partner's platform. Does the retirement apply to us too?**

Not automatically. Claude Sonnet 4.5 is retired on Anthropic-operated platforms, while partner-operated platforms set their own retirement schedules. Your partner's schedule is the one that determines when the model goes away for you, so check it there. Anthropic's model deprecations page lists the retirement date and the recommended replacement.

Before moving, note whether your workload relies on context awareness, the model's automatic tracking of its remaining context window. Only Claude Sonnet 4.5 and Claude Haiku 4.5 have it. On a different model you can set an explicit budget with task budgets, which are in beta and require a model that supports them.